Lena manages the laptop fleet at an architecture firm and pushes settings through MDM (mobile device management) profiles. The firm has moved from Claude Enterprise to Claude Desktop on 3P, which routes inference through its own cloud provider, and she is about to block claude.ai and api.anthropic.com. Her question is whether the app will still learn about new versions.

With MDM or a bootstrap server, Claude Desktop reads its update feed from those same two hosts by default, so she needs to act before the block. One option is to set `updateViaUpdatesHost` to `true` and allow releases.claude.com on the network. The other is to turn off auto-update and distribute new versions herself. Organizations that use the Enterprise Admin Console are a different case, since they shouldn't block those hosts at all.